During a match, a football commentary assistant receives a new question every few seconds. Its developer queues incoming questions while the history is being condensed, and fans notice the lag.

The queue is unnecessary with on-demand compaction on the Claude API (beta `compact-2026-09-04`, `"compaction": {"type": "summarize"}`). While the compaction request runs, the assistant keeps taking turns against the full history. The condition is that nothing already sent is edited: new turns are only appended.

The developer starts the compaction request with exactly the `messages` of an earlier request and answers fans as usual in the meantime. On the first request after the signed `compaction` block arrives, the assistant drops exactly those messages from the front, puts the block first as its own `assistant` message, and sends the beta header. Turns added during the wait remain, with their thinking still verifying.